The `thinking` field of a Claude API thinking block can be empty even when the response finishes normally and a summary was requested. Code that reads or displays summaries should always handle that case. An empty field doesn't invalidate the block: `signature` holds the full thinking in encrypted form, and a block that has a signature goes back to the API unchanged, like any other thinking block.